**`CheckAndStartRawRecording()`**

`CheckAndStartRawRecording()` is an example function in the Windows Meeting SDK reference of the partner-built Zoom plugin (Anthropic's knowledge-work-plugins repository). It fetches an `IMeetingRecordingController*`, returns false if the pointer is null, and asks `CanStartRecording(false, 0)`. Only on `SDKERR_SUCCESS` does it call `StartRawRecording()`. Any other result leads it to call `RequestLocalRecordingPrivilege()` and return false. The version below omits the logging lines.

```cpp
bool CheckAndStartRawRecording() {
    IMeetingRecordingController* recordCtrl =
        meetingService->GetMeetingRecordingController();
    if (!recordCtrl) {
        return false;
    }
    SDKError canStart = recordCtrl->CanStartRecording(false, 0);
    if (canStart == SDKERR_SUCCESS) {
        SDKError err = recordCtrl->StartRawRecording();
        if (err == SDKERR_SUCCESS) {
            return true;
        } else {
            return false;
        }
    } else {
        recordCtrl->RequestLocalRecordingPrivilege();
        return false;
    }
}
```